`make dev` opens the setup of the `openshell-policy` demo (anthropics/claude-quickstarts) by creating a `.venv` with `agentpolicy` and the generated OpenShell gRPC client. It and `make test` need neither API access nor OpenShell. Next, `make keys` copies `policy/` to `state/demo`, creates a local key trusted there and signs every ceiling, the file of maximum network access. `make check` then verifies each signature and proves each profile's grants inside its ceiling. The `hello` profile's ceiling lets curl read `example.com` and nothing else.

```sh
make dev
make test
source .venv/bin/activate
make keys
make check
```